**Can I force Claude Code to update right now? And how do I tell whether it did anything?**

Run this in your shell to apply an update straight away instead of waiting for the next background check:

```bash
claude update
```

The output tells you what happened. A successful install prints a line ending in `to version <new version>`. If nothing newer exists, you see `Claude Code is up to date (<version>)`. Installations managed by Homebrew, WinGet or apk print a different message, `Claude is up to date!`, instead.